What should the tests throw at it? The maintainer of a board-game rulebook editor, written in Python, asks this before shipping the code that opens whichever file Claude names.

For the Claude API text editor tool (`text_editor_20250728`), the `path` value is untrusted model output, and the handler has to reject any request that escapes the project root, the one folder Claude may work in. The test list needs at least these escapes:

- `..` segments that climb out of the folder
- symlinks that lead elsewhere
- absolute paths outside the root
- URL-encoded traversal such as `%2e%2e%2f`

The check relies on the language's built-in path utilities. Python code calls `pathlib.Path.resolve()` to get the canonical path and then `.is_relative_to(root)` to verify it. A final item belongs in code review: the raw `path` is never handed directly to `open()`, `writeFile` or `unlink`.